Markers in a board game scoring app are right horizontally but slightly too high near the bottom of each photo. The app's Claude model, older than Claude 4.7, processes a 1920x1080 photo at 1456x819. The developer had rounded the height up to 840 in the conversion code, since 840 is a multiple of 28.

Claude does pad every image up to a multiple of 28 pixels, but it adds the padding on the bottom and right only. The origin stays at the top left, so no point in the picture moves. Conversion code should divide by the resized size and never by the padded size:

```python
y_original = y * 1080 / 819   # correct: resized height
# y * 1080 / 840 is wrong: padded height
```

Adding a border to the photo beforehand is also a mistake, because developers should not pad images themselves.